**Competitor research lives in Drive, and so do the readers**

Wen, a UX researcher, keeps everything her team has collected about rival products in a Google Drive folder. Her stakeholders only open things that arrive as a Google Doc, so after each competitor review she reformats the results by hand.

The Google Drive connector in Claude Cowork covers both sides. A connector gives Claude direct access to a tool, with permissions under the user's control. Once Wen connects Google Drive, Claude can read the competitor docs folder during a competitive heuristic audit (a scoring of rival screens against usability principles) and write the teardown back as a shareable Doc.

This connector is optional for the audit. A colleague who keeps screenshots and a rubric in a local working folder, shared with Claude in the Claude desktop app, can run the audit without Google Drive.